**Adding the Claude GitHub App to a repository**

For a repository hosted on github.com, Claude Code can guide the installation of the Claude GitHub App, from choosing the repo to configuring the integration, and can optionally add GitHub Actions workflows and secrets. The command that starts this is `/install-github-app`. Other hosts are not supported: a git remote pointing at bitbucket.org or gitlab.com makes the command show a notice and stop before setup begins. Teams that want Claude Code in GitLab pipelines take the GitLab CI/CD route.